**Do Managed Agents transcripts vanish once the session is done?**
*I figured a session that calls MCP tools gets cleaned up on its own afterwards.*

They stay. In Claude Managed Agents (beta), sessions are stateful resources, and a session's transcript persists until you delete it. That holds for agents that use the MCP connector, the feature that connects Model Context Protocol servers to an agent. Claude Managed Agents, MCP connector included, is also not eligible for zero data retention (ZDR). There is a single exception to that rule: self-hosted Managed Agents under Legacy ZDR. If you want a transcript gone, deleting it is your step to take.